**`error.details.error_code` and the uncoded `404` in the Claude Tag API**

`error.details.error_code` is where some Claude Tag API errors carry a code; not every error has one. A `404` that arrives with no code calls for checking the IDs you sent and the `anthropic-beta` header, whose value is `experimental-claude-tag-2026-10-21`. If the request was setting up a channel, also confirm that Claude's Slack app is installed and can see the channel. The Claude Tag API is in beta for Claude Enterprise organizations.